**Q: Does the follow-up skill in the Endgame plugin for Claude only write emails after customer meetings?**

No, its scope is wider in both respects. The `meeting-follow-up` skill generates source-backed follow-up after six kinds of meetings, according to the Endgame plugin's listing in the Claude marketplace: customer, prospect, renewal, implementation, partner and internal account meetings. An internal meeting about an account counts, then, and so does a partner meeting. The follow-up email is also only one of the requests the skill is meant for. The listing names a recap, action items and a CRM (customer relationship management) update as well, so asking for the action items from a renewal meeting is a matching request.